**The `limit` argument of `users.list()` (Claude Admin API, Python SDK)**

`limit` sets the page size when `client.beta.organization.users.list()` lists the members of an Anthropic organization. It does not bound the total, because the returned iterator requests further pages by itself as the loop advances. Each member exposes an `id`, an `email` and a `role`.

```python
for user in client.beta.organization.users.list(limit=10):
    print(f"{user.id}: {user.email} ({user.role})")
```

With 25 members, this loop prints all 25, fetched ten to a page. The method sits under the SDK's `beta` namespace in releases from August 26, 2026 on.